**Design note: assigning Claude models to three workload tiers**

Our service splits traffic into three tiers by budget, and this note records the specifications of one candidate Claude model per tier. Claude Fable 5.2, Claude Sonnet 5.6 and Claude Haiku 5.5 each provide a 1M-token context window and up to 128K output tokens on the synchronous Messages API, so those limits do not separate them. Prices below are input / output per million tokens.

| Tier | Model | Price | Thinking | Default effort | Reliable knowledge cutoff |
| :-- | :-- | :-- | :-- | :-- | :-- |
| Highest budget | Claude Fable 5.2 | $8 / $40 | Adaptive, always on | `high` | June 2026 |
| Middle | Claude Sonnet 5.6 | $2 / $10 | Adaptive, always on | `medium` | October 2026 |
| Lowest | Claude Haiku 5.5 | From $0.10 / $0.50 | Adaptive | `medium` | June 2026 |

Adaptive thinking means that the model chooses how much to think, guided by the effort parameter, whose Claude API default appears in the table. Price does not track recency of knowledge: Sonnet 5.6 costs a quarter of Fable 5.2 and has the later cutoff. The Haiku 5.5 figure is a starting price, so our estimates treat it as a minimum.

Prompt caching needs a per-model rate in the cost sheet. Reading cached tokens costs 2.5% of the base input price on Fable 5.2, as on Fable 5.1, Mythos 5.2 and Mythos 5.1. It costs 5% on Sonnet 5.6, as on Sonnet 5.5, Opus 5.6 and Opus 5.5. Other models, such as Claude Opus 4.7, charge 10%.